**My proxy lowercases header names, so the MCP server gets `mcp-method` instead of `Mcp-Method`. Is that a problem? Could I lowercase everything to be safe?**

The lowercased name is fine, but don't lowercase the values. In MCP Streamable HTTP (protocol version 2026-07-28), header names, which RFC 9110 calls field names, are case-insensitive. Clients and servers MUST compare them without regard to case, so `mcp-method` and `Mcp-Method` are the same header.

Header values are case-sensitive, and that includes method names. `Mcp-Method: tools/call` and `Mcp-Method: Tools/Call` carry different values, so the second wouldn't match a body whose `method` is `tools/call`. Fold case when you look up a header by name, and keep its value as sent.